Moni, Lotte Homeshopping's Claude-powered AI assistant, was the subject of favorable survey findings reported in Anthropic's case study. A survey of the Korean retailer's fashion partners found reduced product launch timelines and increased partner satisfaction after Moni was introduced. The case study also states that the automation freed the quality assurance (QA) team to focus on complex cases while partners received accurate, consistent information without delays.